# Decision guide: planning Claude Desktop single sign-on for your gateway

Answer these questions before setting up work-account sign-in from Claude Desktop to an LLM gateway.

**Which identity provider holds your accounts?**
Microsoft Entra ID and Okta both work, as does any other OpenID Connect provider that doesn't require a client secret. You need admin access to register a new application there. If your accounts are in Google Workspace, don't use it as the provider: Claude Desktop sends no client secret in this sign-in, while Google's token endpoint insists on one even for **Desktop app** clients. For Google sign-in, choose a gateway that runs its own sign-in, such as a Claude apps gateway.

**Is your Entra tenant in GCC High or DoD?**
If so, the registration happens at `https://entra.microsoft.us`, and `login.microsoftonline.us` replaces `login.microsoftonline.com` throughout the setup. Plan on the system browser, because these tenants don't sign in through the OS identity broker.

**Which gateway do you run?**
It must validate JSON Web Tokens (JWTs) and meet Claude Desktop's gateway requirements. LiteLLM, Kong, Envoy, and Azure API Management all support JWT validation. On Kong, Envoy, or Azure API Management, write a JWT validation policy with the same JWKS URL (the address of the provider's public keys), audience, and issuer that a LiteLLM setup would use, so that only tokens your tenant issued for this application pass. Creating user records is a LiteLLM-only step, and other gateways skip it.

**Will developers use Claude Code too?**
When the configuration is managed from the Enterprise Admin Console and developers also sign in to the gateway from Claude Code in the terminal, register a second redirect URI on the application.

**How will settings reach devices?**
You need a way to push managed configuration to user devices, which is your existing MDM.